**Q: I'm comparing the older Claude 3 models. I believe Opus and Haiku had the same context window but very different prices when prompt caching was announced. True?**

True. In Anthropic's prompt caching announcement, Claude 3 Opus and Claude 3 Haiku both had a 200K context window, and their prices per MTok (million tokens) were far apart.

Claude 3 Opus was priced at $15/MTok input, $18.75/MTok cache write, $1.50/MTok cache read and $75/MTok output.

Claude 3 Haiku was priced at $0.25/MTok input, $0.30/MTok cache write, $0.03/MTok cache read and $1.25/MTok output.

A cache write stores content in the prompt cache, and a cache read uses content that is already cached.